A marketing director can see what her department's use of Claude costs, but she has little idea how the team actually uses it. Reading everyone's work herself isn't realistic. A colleague suggests that the same information could also help rank staff before annual reviews.

Smart reports, in the Analytics area of a Claude Enterprise account, fit the first goal. They are reports that Claude writes about how a team uses Claude, drawn from a sample of the team's sessions. They are off by default, so they have to be turned on first. The colleague's idea is one to reject: smart reports aren't designed for evaluating individual performance or making employment decisions, and they shouldn't be used that way. The director can use them to understand the team's use of Claude as she plans spend, and keep them out of reviews.